"Better than what?" a colleague asks when a developer says the auction-catalog writer they built on Claude has improved. The only earlier number came from a dozen hand-picked lots, scored after the first prompt edit had already gone in.

Hill-climbing on an eval, meaning repeated rounds of changing the app and re-scoring it, begins with a baseline. The baseline is a run of the unmodified app across the full eval set, at whatever rep count was chosen, where a rep is one repeat of each prompt. It is recorded in two places: the `baseline/` directory and `_state.json`. A partial run or an already-edited app doesn't qualify. The result reported at the end is the test-set delta against this starting point. If cost matters and the pinned reps and split push the total above the agreed budget ceiling, that gets raised before the baseline runs.